How long something stays in effect differs among the five building blocks used with Claude. A single conversation is the lifetime of a prompt. Persistence within one project describes Projects, persistence across conversations describes Skills, and persistence across sessions describes subagents. A continuous connection is the entry for the Model Context Protocol (MCP). These entries make up the "Persistence" row of the table in Anthropic's "Skills explained" guide.